A real estate team's developer is adapting the containers that connect a listings MCP server to Claude. One line puzzles her: a container forwards to `localhost:8080`, though the service listening on that port is a different container.

It works because of one Compose setting. In the Docker Compose install of MCP tunnels on Claude Platform (research preview), the cloudflared container forwards incoming requests to the `mcp-proxy` container, which listens on `:8080`. The relevant lines of the `cloudflared` service are:

```yaml
command: tunnel --no-autoupdate run --url http://localhost:8080
network_mode: "service:mcp-proxy"
```

`network_mode: "service:mcp-proxy"` puts cloudflared in the proxy's network namespace, so `localhost:8080` inside the cloudflared container reaches the proxy. She should keep the two lines together when editing the file. Both reference compose files, with and without programmatic access, use this setting.